**Serving two MCP servers from one tunnel domain**

One MCP tunnel on Claude Platform (research preview) can send different subdomains to different upstream servers. Give each subdomain its own key and each key an upstream URL, in a flat map with no list items. Here `docs` and its URL are example values:

```yaml
tunnel_domain: abcd1234.tunnel.anthropic.com
routes:
  echo: http://hello-mcp:9000
  docs: http://docs-mcp:9000
```

A request for `docs.abcd1234.tunnel.anthropic.com` loses its domain suffix and matches `docs`. In `config/mcp-proxy.yaml`, the map is `routes`, and the suffix to remove comes from the required `tunnel_domain` field.